**I've used other test frameworks for years. Where's the complete list of matchers for `expect` in the Claude Code mod test kit?**

Look in the type definitions. Open `claude-code/index.d.ts` in the types for your build of Claude Code and search it for `type Matchers`. That type holds the full list of assertions that `expect` offers in a mod test.

It's worth checking there before you write from habit, because the `expect` that you import from `claude-code/testing` has its own set of assertions. `toBe`, `toEqual` and `toHaveLength` are among them, and each one goes after the value being checked, as in `expect(answer.text).toBe('ok')`. For anything beyond those, the `Matchers` type tells you whether the assertion exists in your build.